Content moderation is the name of one of Anthropic's five production guides to common use cases on Claude Platform. The guide presents techniques and best practices for two related jobs that Claude can perform: content filtering, and content moderation in general. It is an in-depth guide to building this use case with Claude.